**How should my error handler branch on conflicts when it sets a plugin's served version in the Claude Enterprise Plugins API?**

Branch on `error_code`, because `POST /v1/organizations/plugins/{plugin_id}` can return three kinds of `409`:

- No `error_code`: an upload to the plugin or another served-version change is still in progress. Retry shortly.
- `scan_pending`: content scanning is on and members cannot be served that version. `400 scan_failed` also rejects versions that cannot be served, so handle it nearby.
- `skill_name_taken`: the plugin is in the library marketplace, and the version contains a skill whose name an organization skill now uses.

For `skill_name_taken`, you have three fixes: choose another version, upload a version with the skill renamed, or remove the organization skill in claude.ai.